`claudeServerToolActivities` and `claudeServerToolActivity(for:)` both yield `ClaudeServerToolActivity` values, the records of server tool calls (web search, web fetch, code execution) in Claude for Foundation Models, a beta Swift package. The first, read as `session.transcript.claudeServerToolActivities`, covers every call in the conversation. The second is called on a `Transcript.Response` entry and locates a call within a response. They differ when the model also calls a client-side tool in that turn: the server result can come in a later response, the method returns the call with no `outcome`, and only the transcript-wide list joins call and result.